**Q: My router reads `workspace_id` from every webhook, since I assumed it's always there. It throws a KeyError on some events. Why?**

Some event families do not have that field. In the Claude API's beta webhooks, the data of `user_profile.*`, `external_key.*` and `external_storage.*` events includes `organization_id` but has no `workspace_id`. Session, vault, vault credential and memory store events include both `organization_id` and `workspace_id`, so code tested only against those types appears to work.

Treat `workspace_id` as absent for those three families and route them by organization. In Python, with `event` as the parsed JSON payload:

```python
data = event["data"]
organization_id = data["organization_id"]
workspace_id = data.get("workspace_id")  # None for user_profile.*, external_key.*, external_storage.*
```